Worried about a growing test matrix, the lead engineer of a freight-quoting tool asks how many variants of the incoming request her server must recognize, given that shippers can add the tool's connector from more than one place in Claude.

The answer is one. In sign-up from a connector, part of the beta for signing in with Claude, the outer request travels from Claude to the freight tool's authorization server. Its purpose is to ask for access to the person's account with the freight tool. That request is identical from every place that displays the **Continue with Claude** dialog box, so a single implementation handles all of them. It shouldn't be confused with the second request nested inside it, which the tool itself sends to `auth.claude.com` to learn who the person is. The beta's endpoints, parameters and behavior can change.